Beta headers give a Claude API request access to experimental features and new model capabilities before they become part of the standard API. The computer use tool, which lets Claude control a desktop, has two of them: `computer-use-2025-11-24` for the `computer_20251124` tool version and `computer-use-2025-01-24` for `computer_20250124`. Each of these earlier tool versions requires its header on every request. Bash or text editor tools in the same request don't need it. Amazon Bedrock's InvokeModel API takes `computer-use-2025-11-24` in the request body instead of in a header:

```json
{"anthropic_beta": ["computer-use-2025-11-24"]}
```